**I type fast and prompts keep popping up. If Claude Code shows a plan with "Yes" highlighted and I just start typing, where do my words go? And in VS Code?**

They go to Claude. Claude Code 2.1.341 (December 9, 2026) improved plan approval so that text you start typing while "Yes" is selected is sent to Claude as feedback.

In VS Code, the same release changed permission prompts and questions to leave the keyboard in the message box. When one of them appears in the middle of your sentence, you can keep typing there.